Group 6 of the onboarding interview in Anthropic's Claude for Manufacturing plugin, Sites, opens with "Is this one plant, or several?" For several plants, the skill tells Claude to collect their names and ask which one is the default for a run that does not specify. Groups 4 (time configuration), 5 (vocabulary and report depth) and 7 (capability profile and machining data) are then asked per site, with inheritance offered so only the differences are needed instead of a repeated interview.